To submit Messages API requests in bulk from a shell, wrap each one's parameters in `params`, label it with your own `custom_id`, and list the entries under `requests`. The curl call below sends the API key as a bearer token, sets `anthropic-version` to `2026-10-21`, and batches one "Hello, world" message for `claude-opus-5-5`.

```bash
curl https://api.anthropic.com/v1/messages/batches \
    -H 'Content-Type: application/json' \
    -H 'anthropic-version: 2026-10-21' \
    -H "Authorization: Bearer $ANTHROPIC_API_KEY" \
    -d '{"requests": [{"custom_id": "my-custom-id-1", "params": {"max_tokens": 1024, "messages": [{"content": "Hello, world", "role": "user"}], "model": "claude-opus-5-5"}}]}'
```

The operation being called is Create a Message Batch, in the beta version of the Claude API's Message Batches API.